Zoom Rivet, Zoom's official API client library, is shown making three calls in the OpenAPI reference of the Zoom plugin for Claude (anthropics/knowledge-work-plugins). With a client named `zoom`, `zoom.meetings.create` takes a `userId` and a `body`, `zoom.users.list` takes no arguments, and `zoom.cloudRecordings.list` takes a `userId` plus `from` and `to` date strings.

```typescript
const meeting = await zoom.meetings.create({
  userId: 'me',
  body: {
    topic: 'My Meeting',
    type: 2,
    duration: 60,
  },
});

const users = await zoom.users.list();

const recordings = await zoom.cloudRecordings.list({
  userId: 'me',
  from: '2024-01-01',
  to: '2024-01-31',
});
```